`Anthropic.Models.Beta.Messages.MessageCreateParams` is the request type that the Anthropic C# SDK expects when code calls a beta endpoint of the Claude API through `client.Beta.Messages.*`. It has a twin with the identical short name, `Anthropic.Models.Messages.MessageCreateParams`, which is the one to build for calls through `client.Messages.*`. The two are distinguished by namespace, so the namespace must match the client path. A file that uses both paths can tell them apart with C# aliases:

```csharp
using BetaParams = Anthropic.Models.Beta.Messages.MessageCreateParams; // client.Beta.Messages.*
using NonBetaParams = Anthropic.Models.Messages.MessageCreateParams;   // client.Messages.*
```